**Q: Only got 100 remote sessions back from the Claude Compliance API. Where's the rest?**

One hundred is the default page size. `GET /v1/compliance/apps/sessions/remote`, available to Claude Enterprise organizations, returns at most `limit` results per response, with a default of 100 and a maximum of 500. To fetch more, read the `next_page` token in the response, such as `"page_AAEfMk93cXpYdGxrZXk"`, and send it as the `page` query parameter on your next request. Repeat until `next_page` is `null`, which signals the end.

By default (`order_by=created_at`), results arrive in reverse chronological order by `created_at`, so the first page holds the newest sessions and older ones follow on later pages.